**How a Claude Code hook sees a long web page being read further**

To continue through a long web page, Claude skips a number of characters from the page's start, for example 100000. On Claude Code v2.1.290 or later, a PreToolUse hook, which fires ahead of the tool call, sees that count in the optional `offset` field. Beside it are the address being fetched, `url`, and the instruction applied to the fetched content, `prompt`. The unit of `offset` here is characters, not lines. These fields make up the `tool_input` of `WebFetch`.

```json
"tool_input": {
  "url": "https://example.com/api",
  "prompt": "Extract the API endpoints",
  "offset": 100000
}
```